**Q: Where should the login check go when I expose a Claude Agent SDK agent over HTTP? In the agent's code? And where do conversations get saved?**

Keep authentication out of the agent. In the architecture from the Claude Cookbook's hosting guide for a Python Claude Agent SDK agent (May 22, 2026), a caller reaches a gateway first, and the gateway handles auth, which is not the agent's job. The request is then routed to the agent container that owns the session, or a container is spawned for it, and that container calls the Anthropic API. Sessions, the on-disk records of prompt history, tool calls and results, are persisted by the agent container to `/data`. An orchestrator looks after container lifecycle.